`response.content`, returned by `client.messages.create` in the Claude API TypeScript SDK, has the type `ContentBlock[]`. `ContentBlock` is a discriminated union, meaning that each block's `type` field tells which shape it has. TypeScript reports an error on `content[0].text` when no narrowing has happened, so code checks `block.type === "text"` before reading `block.text`.

```typescript
for (const block of response.content) {
  if (block.type === "text") {
    console.log(block.text);
  }
}
```